**Q: Could someone paste a working curl command for listing connector requests? I just want to see a response before I write any code.**

This call to the Claude API lists your organization's Connector Requests, the most recently requested first:

```bash
curl https://api.anthropic.com/v1/organizations/connector_requests \
    -H 'anthropic-version: 2026-10-21' \
    -H 'anthropic-beta: ce-connectors-2026-09-16' \
    -H "Authorization: Bearer $ANTHROPIC_API_KEY"
```

Set `ANTHROPIC_API_KEY` to an Admin API key with the `read:connectors` or `read:org_audit` scope, or to a Compliance Access Key with `read:compliance_org_data`, a scope accepted only while the Compliance API is enabled. Keep the `anthropic-beta` line, since the request returns `404` without it. The Connectors API is in beta for Claude Enterprise organizations only, and it is unavailable to Claude Platform (Claude Console) organizations and those with HIPAA readiness enabled.